Pushwoosh ManyMoney, the Claude marketplace plugin that connects an AI client to a Pushwoosh project, lists tools for archiving, cancelling and checking. Two carry the archive prefix, `archive_journey` and `archive_journey_v2`. The cancelling tool is `cancel_message`, and the checking tool is `check_device`. The plugin's tool list also includes `compile_filter`.